**One repo, one Claude Code plugin called `deploy-helper`. What's the minimal marketplace setup?**

Save a file named `marketplace.json` in the `.claude-plugin/` folder, next to the plugin's manifest, `plugin.json`. That file is the marketplace, the catalog that users install from. It needs one plugin entry:

```json
{
  "name": "your-marketplace",
  "owner": { "name": "Your Name" },
  "plugins": [
    { "name": "deploy-helper", "source": "./" }
  ]
}
```

Two values in the entry deserve attention. Setting `source` to `"./"` points at the repository root, where the plugin lives. The entry's `name` should be identical to the `name` in `plugin.json`, which is `deploy-helper` in this case. Swap in your own marketplace name and owner name.